A solo founder wants an AI to build a whole application, but the job is too large for one sitting. Her question is how the work can carry over from one session to the next.

The Autonomous Coding Agent in Claude Quickstarts (anthropics/claude-quickstarts) demonstrates an approach. Powered by the Claude Agent SDK, it uses a two-agent pattern made of an initializer and a coding agent, and this pair can build complete applications over multiple sessions. Progress is persisted in two ways: through git, and through a feature list that the agent works through incrementally. She can start from this project with a Claude API key and adjust it to the application she has in mind.